**Why model discovery is unavailable on Mantle**

Claude Desktop on 3P, the third-party inference setup of Claude Desktop, cannot discover models when its provider is Amazon Bedrock Mantle, because Mantle exposes no endpoint for listing them. The administrator therefore has to name the models in the configuration. One **Model list** entry under **Models** in the in-app configuration window is the minimum. The configuration key involved, mandatory for Mantle, is `inferenceModels`.